**A style guide I don't want cited, next to articles I do**

*My Claude API request has three articles plus a style guide, all as document blocks. I assumed I'd enable citations on the articles and leave the guide alone. Fine?*

No, that combination isn't allowed. Citations, which point Claude's claims back to passages in your documents, are switched on by setting `citations.enabled=true` on each document block. In Python, the field on a block looks like this:

```python
"citations": {"enabled": True}
```

Although the setting lives on individual documents, one request can't contain both documents with citations enabled and documents without. If the style guide is sent as a document alongside the three cited articles, it needs the setting too.